**I'm a little nervous about this. If I connect Claude to BillingMart, could it send an invoice to my client or charge someone before I've had a look?**

BillingMart's marketplace listing says that a person stays in the loop for those actions. In BillingMart's MCP server, which connects Claude to your BillingMart workspace, writes create drafts. Actions that send communications or move money are handled differently: they become requests for human approval inside BillingMart. So asking Claude to prepare an invoice gives you a draft, while a request to send a message to a client or to collect a payment turns into something that a human approves in BillingMart.